**Worked example: taking a new EFS workspace to real traffic**

An administrator has turned on Enterprise Frontier Safeguards (EFS, in beta) for a new workspace on Claude Platform on AWS. Her Amazon S3 bucket is outside `us-east-2`, and no other workspace sends data to it.

She begins with a few test requests that contain no sensitive data, then watches the bucket she chose under **Sealed Safety Data storage**, which receives prompts, responses, and model reasoning encrypted in Anthropic's format. New objects appear under `slab/` or `safeguards-data/slab/` once the bucket selection takes effect. The first one arrives at 14:05. Real traffic has to wait 10 minutes after that first object, so her earliest start is 14:15.

While waiting, she selects the workspace on the Claude Console's Workspaces page and looks at **Cases, transcripts** under **Data retention**. It says **Not copied to your storage**. She goes to the workspace's Data retention page, selects her bucket under **Safety Case and Transcript storage**, and clicks **Save**. That setting controls where the Transcripts and Safety Cases that her team reads are sent.

She also wants to know who is reaching the bucket. In AWS CloudTrail she opens **Event history** in `us-east-2`, the region to check regardless of where the bucket is. She reviews the `AssumeRole` calls into the IAM roles that her setup created. Her setup file came from the Claude Console and names Anthropic's account `804820989669`, and each call comes from that account, as it should.